The `tools` list in Anthropic's Python async tool loop example for the Claude Messages API declares three tools. First comes `run_tests`, a slow custom tool that the loop runs in the background. Second is `list_packages`, a quick custom tool that gets an immediate answer. The wait tool takes the last place, with `max_wait_seconds` set to 600.

```python
MAX_WAIT_SECONDS = 600

tools = [
    {
        "name": "run_tests",
        "description": "Run the test suite of one package. A run takes minutes.",
        "input_schema": {
            "type": "object",
            "properties": {
                "package": {"type": "string", "description": "The name of the package"}
            },
            "required": ["package"],
        },
    },
    {
        "name": "list_packages",
        "description": "List the packages in the repository.",
        "input_schema": {"type": "object", "properties": {}},
    },
    {"type": "wait_20261101", "name": "wait", "max_wait_seconds": MAX_WAIT_SECONDS},
]
```